MCP servers that work in the Claude Desktop app can be missing from the standalone Claude Code CLI. When they are defined in `claude_desktop_config.json`, the reason is that the CLI doesn't load servers from that file. On macOS and WSL, the fix is to copy them into `~/.claude.json`, a file where configured MCP servers work in both the CLI and local Desktop sessions. The command that performs the copy is:

```bash
claude mcp add-from-claude-desktop
```